**Checklist before the first session on a `limited` Claude Managed Agents environment**

Under the `limited` network policy, a Claude Managed Agents container can reach only what has been explicitly allowed. Several omissions produce a rejected request instead of a running session, so these checks are worth making in advance.

1. **Have an environment ID ready.** Session creation needs `environment_id`, the reference to the environment whose configuration the session's container uses.

2. **Write out the opt-ins.** The `limited` policy accepts three fields, each optional:

```json
{
  "networking": {
    "type": "limited",
    "allow_package_managers": true,
    "allow_mcp_servers": true,
    "allowed_hosts": ["api.example.com"]
  }
}
```

   Optional means the block is valid without them. The job may still depend on them, as the next two checks show.

3. **Check whether the agent declares MCP servers.** If it does, they must be reachable. The shorter route is `allow_mcp_servers: true`, which admits the agent's configured MCP endpoints with no host entries; left unset, it is `false`. The alternative is one `allowed_hosts` entry per MCP server domain. Skipping both makes session creation fail with a 400 that lists the blocked hosts, and that list tells you which domains to add.

4. **Check whether the environment uses `packages`.** Only one setting satisfies this case: `allow_package_managers: true`. Without it the request fails with a 400, even when the registry's hostname appears in `allowed_hosts`.

Checks 3 and 4 differ in a way that is easy to mix up. `allowed_hosts` can stand in for `allow_mcp_servers`, but it cannot stand in for `allow_package_managers` when `packages` is used.